**Get IP Allowlist credentials in Claude Console**

In a Claude Console organization, the beta Claude API endpoint `GET /v1/organizations/ip_allowlist` accepts these credentials:

- an Admin API key;
- an OAuth access token with the `org:admin` scope;
- a personal key or a service account key, on two conditions: the key isn't scoped to a workspace, and its linked account has the admin role.

The endpoint returns the organization's IP allowlist and whether it is enforced. Whichever credential is used, the header `anthropic-beta: admin-ip-allowlist-2026-10-22` is required.